A designer who builds interactive demos asks a colleague what Anthropic could do with her work if she signed its repository's terms, and whether she could withdraw permission a year later.

Section 2 (Grant of Copyright License) of the claude-code-playground Individual Contributor License Agreement (CLA) v2.2 answers both points. The contributor grants Anthropic, PBC, and recipients of software it distributes, a "perpetual, worldwide, non-exclusive, no-charge, royalty-free, irrevocable copyright license." The license lets them reproduce, prepare derivative works of, publicly display, publicly perform, sublicense and distribute the contributions and such derivative works, subject to the agreement's terms and conditions. Because it is perpetual and irrevocable, she could not take it back later. It carries no charge or royalty, and it is non-exclusive.